To show that it can trade a signed identity assertion from Claude for an access token, a connector's authorization server advertises two values in its RFC 8414 metadata, shown here as an excerpt:

```json
"grant_types_supported": [
  "authorization_code",
  "refresh_token",
  "urn:ietf:params:oauth:grant-type:jwt-bearer"
],
"authorization_grant_profiles_supported": [
  "urn:ietf:params:oauth:grant-profile:id-jag"
]
```

The last grant type is the JWT bearer grant, and the token endpoint must actually accept it. The profile is ID-JAG, the Identity Assertion JWT Authorization Grant. Publishing both is the first authorization server requirement of Enterprise Managed Auth, available on Claude Team and Enterprise plans.